**When a plugin marketplace must be pinned in Claude Desktop on 3P**

A private repository that is fetched with a credential can deliver plugins automatically without being pinned, and so can four Anthropic-curated marketplaces when `ref` is left out. Other marketplaces on a public host must be fixed to exact content before Claude Desktop on 3P (third-party deployments) installs from them automatically. Git-based entries use a full commit SHA in `ref`, and `url` entries use `manifestSha256`. The requirement covers `allowedPluginMarketplaces` entries whose `installationPreference` is `auto_install` or `required`.

```json
{
  "source": "url",
  "url": "https://example.com/marketplace.json",
  "manifestSha256": "<SHA-256 of marketplace.json>",
  "installationPreference": "auto_install"
}
```